**Q: I'm new to this and still finding my way around. Our finance people keep mentioning subsidiaries and accounting books. Does the NetSuite connection for Claude list any tools that touch those?**

It does. The NetSuite listing in the Claude marketplace includes `ns_getSubsidiaries` and `ns_getAccountingBooks`, whose names match the two things your finance team mentions. Two more tools with the same `ns_get` opening appear on the listing as well: `ns_getAccountingContexts` and `ns_getNexusIds`. Take care to keep the two accounting tools apart, since `ns_getAccountingBooks` and `ns_getAccountingContexts` are separate entries with similar names. All four are part of the listing's 17 tools for connecting Claude to NetSuite data.